Parallel tool use has three conditions attached to its latency benefit on the Claude API. The feature refers to one response in which Claude calls several independent tools. First, the code must not disable parallel calls. Second, the application must execute those calls concurrently, since a loop over them keeps the wait. Third, every result must be returned in one user message, placed before any text. An exception covers tools that have side effects or must run in a set order: these may need to remain sequential.